**Q: What happens if my user ignores the choices Claude offers and types their own message? Python Agent SDK, `AskUserQuestion`.**

The typed text lands in the `response` field of the tool's output. `AskUserQuestion` is the built-in tool for asking clarifying questions during execution, and `response` holds a freeform reply that the user typed instead of answering those questions. When `response` is set, Claude receives "The user responded: ..." in place of the answer list. If your app records outcomes from `UserMessage.tool_use_result`, check `response` before `answers`, since it replaces the answer list in what Claude receives.

```python
reply = result.get("response")
if reply:
    print("Freeform reply:", reply)
else:
    print("Answers:", result["answers"])
```